When a task depends on documents stored locally, such as PDFs sitting in a folder on a laptop, the choice between claude.ai and the desktop app matters. Both are ways to begin with Claude Cowork, Claude's way of taking on whole tasks and delivering finished work. For files on the computer, the right entry point is the Claude desktop app.